**Annotated timeline: an interrupt races an approval in Claude Managed Agents**

Custom tools in Claude Managed Agents run in your application. The session emits `agent.custom_tool_use` with the inputs, you answer with `user.custom_tool_result`, and the session resumes after all blocking calls are resolved (with async tools it can remain `running` in the meantime). The sequence below follows one call to a tool named `publish_post`.

1. `agent.custom_tool_use` arrives with `evaluated_permission` equal to `ask`. The client shows an editor an approval prompt.
2. An interrupt closes the call while the prompt is still open.
3. The editor approves, and the client sends `user.tool_confirmation`.
4. The request returns 200. A closed call's confirmation gets this status too, so it is no evidence that the call is open.

At this point two clients behave differently. One confirms, runs and reports in a straight line, and it publishes the post for a call that has already closed. The other, built for real users, runs the tool only after the server echoes its `allow` on the event stream. A closed call gets no echo, so this client never publishes.

**Note on waiting.** The echo can be held until earlier calls in the same turn are answered. If the turn also requested `fetch_draft` before `publish_post`, the client answers `fetch_draft` without waiting for the echo.

**Note on giving up.** A missing echo could mean a delay, so the client needs positive evidence of closure. Either of two things supplies it: the call shows a result that this client did not send, or the call's thread has ended. The client then skips the call. The same test applies after reconnecting to a paused session.